**The per-change savings in my Claude API latency report don't sum to the total speedup. Did I botch the measurement?**

Not necessarily. In a measured latency-optimization search, which weighs many changes against each other on an eval, a kept change's share is defined by removal. You take the chosen result, remove that change alone, and record how seconds, quality and cost per task move. Changes interact, so what one contributes depends on what else is switched on, and the shares need not add up to the whole gain. Report each share as measured, covering all three quantities, and take the overall gain from comparing the full result with the baseline, meaning your current setup.